Elias inherited an organization-wide Anthropic notification endpoint that already exists outside Terraform. He wants to manage it with the rest of his code without deleting it and starting over.

The Anthropic Terraform provider supports importing `anthropic_beta_organization_webhook` by the endpoint's ID. One way is the `terraform import` command, which takes the resource address followed by the webhook endpoint ID:

```shell
terraform import anthropic_beta_organization_webhook.example_beta_organization_webhook '<webhook_endpoint_id>'
```

Elias replaces `example_beta_organization_webhook` with his own resource name and `<webhook_endpoint_id>` with the real ID. This resource needs an organization-level credential, and importing doesn't bring the signing secret into Terraform, because the secret isn't an attribute.